**Getting a prompt from draft to client use in MCP**

Before any client can use a server-side prompt, someone drafts it, evaluates it and confirms that it fits what the Model Context Protocol (MCP) server is for. The finished text then moves into the Python server code under `@mcp.prompt`. From that point a client may ask for it whenever it likes, sending arguments along, and the prompt function takes those as keyword arguments to tailor the content it returns. This sequence of authoring, defining, requesting and customizing is the MCP prompt workflow.